**Worked arithmetic: from cron expression to actual start time**

Predicting when a Claude Managed Agents scheduled deployment (beta, `managed-agents-2026-04-01`) will start a session takes two steps: resolve the schedule, then allow for jitter.

*Step 1: resolve the schedule.* The `expression` is standard POSIX cron with five fields, `minute hour day-of-month month day-of-week`, and the `timezone` is an IANA identifier such as `"America/Los_Angeles"`. Matching is done against the literal wall clock. The expression `"0 20 * * *"` in `America/New_York` therefore means 8:00 PM local time under both EST and EDT. The deployment's `schedule.upcoming_runs_at` lists the resulting times exactly.

*Step 2: add jitter.* To spread load, execution is shifted by up to 15% of the interval between runs, floored at 5 seconds and capped at 9 minutes.

| Expression | Interval | 15% of interval | Maximum jitter |
|---|---|---|---|
| `* * * * *` | 1 minute | 9 seconds | 9 seconds |
| `0,30 * * * *` | 30 minutes | 4.5 minutes | 4.5 minutes |
| `0 * * * *` | 1 hour | 9 minutes | 9 minutes |
| `0 20 * * *` | 1 day | 216 minutes | 9 minutes (cap) |

A job that consumes the hourly agent's output should not assume the session began on the hour.

*After the fact.* Each trigger attempt leaves a deployment run record. Its `trigger_context`, for instance `{"type": "schedule", "scheduled_at": "2026-05-09T00:00:00Z"}`, shows what triggered the attempt, next to `created_at`, `deployment_id` and the `agent` entry with its `id` and `version`. If no session appeared because the environment was archived, the record reports `environment_archived_error` as its `error.type`.